**Q: Where do I check my weekly Claude Design allowance? I remember it being separate from my other usage.**

It used to be, but there's no separate allowance to track now. Claude Design previously had its own weekly allowance; all of its activity now counts toward your plan's shared limits. It draws on the same pool as the rest of your work with Claude, including Claude Code.

Complex projects use up more of that pool, such as those with large codebases or many iterations.

Once you hit your usage limits, Claude Design is unavailable until they reset. The exception is if you've enabled usage credits, which let you keep working past your included limits.